Some work in a Claude Managed Agents integration happens once, and some happens every time the app is invoked. The one-time part is setup: agent and environment definitions are written as files, the `ant` CLI syncs them through `ant apply`, and the IDs end up in `claude-lock.json`. The repeated part is runtime SDK code that starts a session, meaning one run of the agent. Mixing them, so that an unguarded `agents.create()` sits next to `sessions.create()`, yields one new agent per run and is the number one mistake. When everything must live in one Python file, creation goes under `if not os.getenv("AGENT_ID"):`.